A reviewer reading a Claude Workload Identity Federation (WIF) rule for AWS may find an asterisk where the role name should be. That wildcard lets more than one IAM role map to a single Anthropic service account, so the question to ask is whether those roles are meant to share it. If only one role calls the Claude API, the guidance to be as specific as the workload allows applies, and the full role ARN should replace the wildcard. The field under review is `subject_prefix`, shown here in its broad form:

```json
"subject_prefix": "arn:aws:iam::123456789012:role/*"
```